The ralph-loop Claude Code plugin's `hooks/stop-hook.sh` enforces an iteration cap read from the state file `.claude/ralph-loop.local.md`. When `max_iterations` is greater than 0 and `iteration` has reached or passed it, the script prints a stop message, deletes the state file and exits 0. A `max_iterations` of 0 skips this check.

```bash
if [[ $MAX_ITERATIONS -gt 0 ]] && [[ $ITERATION -ge $MAX_ITERATIONS ]]; then
  echo "🛑 Ralph loop: Max iterations ($MAX_ITERATIONS) reached."
  rm "$RALPH_STATE_FILE"
  exit 0
fi
```